**The `ApiKeySource` union and its unreported members (TypeScript Agent SDK)**

`ApiKeySource` types the `apiKeySource` field of the TypeScript Agent SDK's init message. From Agent SDK v0.3.234 onward, it lists the four values Claude Code actually reports, shown first below. The other five remain in the union so that older code keeps compiling, and Claude Code doesn't report them.

```typescript
type ApiKeySource =
 | "ANTHROPIC_API_KEY"
 | "apiKeyHelper"
 | "/login managed key"
 | "none"
 | "user"
 | "project"
 | "org"
 | "temporary"
 | "oauth";
```